Organization first, workspace second: that's the order for bringing your own AWS KMS key into use on Claude Platform. Registration happens for the organization in the Claude Console, and the link to a workspace is made afterward by choosing that workspace on the Data retention page. Choose carefully, because a workspace keeps the key it was given, with no removal or replacement later. The feature is customer-managed encryption keys (CMEK), and the organization-level list is labeled **Encryption keys**.